A developer at an energy utility tests Claude's Compliance API from a terminal with two credentials. She exported both under one name, so the second replaced the first and her chat requests went out with the wrong key.

Keeping each key type in its own environment variable avoids this:

```bash
export ANTHROPIC_COMPLIANCE_ACCESS_KEY=sk-ant-api01-...
export ANTHROPIC_ADMIN_KEY=sk-ant-admin01-...
```

The first holds a Compliance Access Key, created in claude.ai. Anthropic's Compliance API shell and cURL examples read from `$ANTHROPIC_COMPLIANCE_ACCESS_KEY`.

The second holds a Console Admin API key, created in the Claude Console. Its distinct name stops it from overwriting the Compliance Access Key when both are provisioned. To call the Activity Feed, the record of organization events, with the Admin key, swap `$ANTHROPIC_ADMIN_KEY` into the example. The Compliance API must already be enabled for that Console organization.